**`@./notes.txt` in a document read from stdin**

`@./notes.txt` is an example of a file reference. When `ant`, the command-line tool for the Claude API, finds one in a JSON or YAML request body passed on stdin, it expands the reference: it reads the named file and sends the contents in the request. Such a document can name any file that you can read, so use one only if you trust where it came from as much as your own command line.